**Revenue metric tools in the ChartMogul plugin for Claude: what are the names?**

The Claude marketplace listing for ChartMogul shows these seven tools for revenue metrics, spelled exactly like this:

- `ARPA`
- `ASP`
- `CMRR`
- `CMRR_movements`
- `LTV`
- `MRR_and_ARR`
- `MRR_movements`

MRR (monthly recurring revenue) and ARR (annual recurring revenue) appear together in a single name, `MRR_and_ARR`. Two of the seven end in `_movements`, namely `CMRR_movements` and `MRR_movements`. All seven use capital letters for the metric abbreviations, unlike the lowercase names of the plugin's other listed tools, such as `cohorts`.